**A wide internal firewall rule can expose a proxy listener**

A narrow rule admitting only runner traffic does little if a broader internal rule elsewhere in the cloud network also opens the same port. That is the check to make when restricting who can connect to the self-hosted Agent Proxy (public beta), the Linux VM service through which self-hosted Claude Code sessions reach allowed hosts. On clouds that provide security groups or a network firewall, configure the proxy VM's inbound restrictions in that layer, then look for any wide internal allowance that reaches the listener.